**A script that's waiting on my answer is always safe when I send a new message, isn't it? That's what we built around.**

There is an exception in Claude Managed Agents (beta) sessions with async tools. An `exhausted` error (a `session.error` with `retry_status` type `exhausted`) from outside a model request can come as a thread starts to run again. If it comes after you answered the last waiting call, or after the server resumed work on a `running` thread, the thread goes idle with `retries_exhausted`.

When that thread next runs, the server ends every open script, including those that wait on you. Ending a script closes its open calls with `is_error` set to `true`, and an answer for a closed call has no effect on the call.